Inference hooks give a Claude Enterprise organization's AI security server a binary choice about each governed request. The server's reply, called a verdict, either allows the request or denies it. An allow looks like this:

```json
{"action": "allow"}
```

A deny rejects the request and carries a reason for the user. There is no third option: the server can't send back a rewritten prompt, and it can't redact part of one.